**Why one Claude plugin can load differently on each surface**

People add a Claude plugin once and use it in several places, yet those places do not all load the same parts of the package. What Chat loads, what Cowork loads, and what Claude Code loads are different. A design chosen without accounting for this may rely on a part that a given surface does not load, so before settling on one, review plugin feature support across platforms.